**`ANTHROPIC_API_KEY` and `ANTHROPIC_AUTH_TOKEN` during flagged message reads**

`ANTHROPIC_API_KEY` and `ANTHROPIC_AUTH_TOKEN` are environment variables that override the token the CLI and the SDK would otherwise take from your sign-in or federation settings. On Claude Platform, reading a Safety Case's flagged messages through the beta Safety Cases API relies on that token, which has the `flagged_messages:read` scope. Unset both variables first, along with any other variable that overrides the token:

```bash
unset ANTHROPIC_API_KEY ANTHROPIC_AUTH_TOKEN
```